**Q: I'd love the analyst from the Chat SDK × Claude Managed Agents quickstart to send me a scheduled brief every morning without my asking. I suspect the browser version can't do that on its own, though?**

Your suspicion is correct. The quickstart uses the web adapter of Vercel's Chat SDK, and web v1 has no path for proactive sends such as scheduled briefs. The adapter can only write during a request that it is answering, so a message has to come in before anything goes out.

For anything the bot initiates, use one of the Chat SDK's push-capable adapters: Slack, Telegram or WhatsApp.